**What the Firecrawl plugin helps users do**

The Firecrawl plugin, according to its listing in the Claude marketplace, helps users with four main kinds of work. It helps them search the web. It helps them extract content from pages and from documents. It helps them discover structured data providers. Finally, it helps them research two kinds of material: developer documentation and scientific papers. The listing names further supported features, such as multi-page crawls, after these four.